**Q: Our staff keep grumbling about typing codes. Can Claude Desktop on 3P with Microsoft Foundry just send them to a normal Microsoft web login instead?**

Yes. Set `inferenceFoundryAuthFlow` to `browser`. In this flow, Claude Desktop opens the Microsoft sign-in page in the default browser, and the user signs in and approves access there. The browser then shows a confirmation page, and the user switches back to the app. There is no verification code at any point. The Entra ID app registration must be ready for this flow: add the **Mobile and desktop applications** platform with the redirect URI `http://127.0.0.1/callback`, using the literal address `127.0.0.1` and not `localhost`.